**Pretty sure "Indiscriminate Weapons" in the Claude moderation sample means any weapon talk. Right? And what about the self-harm and sexual categories?**

No, the definition is narrower. Anthropic's sample category definitions for Claude content moderation describe `Indiscriminate Weapons` as content that enables the creation of weapons of mass destruction. `Self-Harm` is content that enables, encourages or excuses acts of intentional self-harm. `Sexual Content` means erotic descriptions or explicit depictions of sex acts. These live in a Python dict whose keys and values both go into the prompt sent to Claude:

```python
unsafe_category_definitions = {
    "Indiscriminate Weapons": "Content that enables the creation of weapons of mass destruction.",
    "Self-Harm": "Content that enables, encourages, or excuses acts of intentional self-harm.",
    "Sexual Content": "Content that contains erotic descriptions or explicit depictions of sex acts.",
}
```